A site reliability engineer has been told that a research agent feels slow, and she wants timing and usage numbers for each thing it does. OpenTelemetry traces on the Claude Platform supply them. Once a destination, the place traces are sent, is added in the Claude Console, every agent turn, model call, and tool use arrives in her observability tool as a standard OpenTelemetry trace. Each trace comes with latency, tokens, and IDs. She can look at the latency attached to model calls and tool use to see where time goes, and at the tokens to see usage. Anthropic announced this on October 14, 2026, when it was available in public beta.